Around each Claude request in a car-rental booking assistant sits a home-made decorator that opens a trace record, runs the call, and closes the record. The Python app already uses OpenTelemetry for its other work, and the team is tired of remembering to apply the decorator.

The Anthropic Python SDK supports OpenTelemetry tracing directly. It emits a span, OpenTelemetry's record of one operation, for each request that it sends. There is one condition: the application must register an OpenTelemetry tracer provider, the object that OpenTelemetry uses to create spans. Once the booking assistant has registered one, a call such as `client.messages.create(...)` produces a span from the SDK itself.

Those spans can be sent to the team's observability platform. The decorator no longer has to create a span for every Claude request, so the team can remove that part of it.